Hana is building a command menu for her company's coding assistant. She wants a badge on the commands that belong to Claude Code itself, and she keeps a hard-coded list of names that mislabels a command her team redefined.

The TypeScript Claude Agent SDK describes each available command with `SlashCommand`:

```typescript
type SlashCommand = {
  name: string;
  description: string;
  argumentHint: string;
  aliases?: string[];
  builtin?: boolean;
};

const badge = (cmd: SlashCommand) => (cmd.builtin === true ? "Claude Code" : "");
```

`builtin` is `true` when the command is Claude Code's own and typing `/name` runs it. The field is absent for a command defined by a user, project, plugin or MCP server. It is also absent for a bundled command that one of those replaces by name. Hana should therefore test for `true` rather than expect `false`. The field requires Agent SDK v0.3.277 or later.